**What developers see when a gateway credential meets a forced login**

Combining a credential for an LLM gateway with a forced-login key (`forceLoginMethod`, `forceLoginOrgUUID`, or `forceLoginGatewayUrl`) in Claude Code managed settings is a misconfiguration, and the wording developers see depends on what the file sets. If it contains `forceLoginGatewayUrl`, or has `forceLoginMethod` set to `"gateway"`, Claude Code reports `Administrator policy requires a Cloud gateway sign-in`. In the other cases the text reads `This machine's managed settings require a first-party login`.